**Q: One App Attest integration holds three of our bundle IDs. If I revoke it to shut off the app we're discontinuing, do the other two keep working? Is there an undo?**

No on both counts. An app integration is the Claude Console registration that lets iOS and macOS apps call the Claude API with App Attest, and revoking it covers every bundle ID it contains, so all three lose access. Its outstanding tokens are revoked, and devices can't request new ones.

Revocation, meant for stopping a compromised or retired app, is permanent. To bring the other two apps back, create a new app integration and update them to use its client ID.